**Q: Starting a Claude cost search on the top model tier worries my finance side. Is the spend capped?**

Partly. The staircase walk tests cells in a grid of model tiers and effort levels, and it enters at the highest cost-plausible new-generation tier at low effort. That entry probe is budget-bounded, because it is the tier's cheapest cell.

The exposure comes if it fails your quality floor. You then step right along the top row to higher effort, and until the first pass there is no incumbent, meaning no passing cell whose cost limits later probes. That stretch is cost-unbounded by construction, the price of testing whether your eval is within the models' reach. After a first pass, you step only into cells projected to cost less than the incumbent.